Prompting Claude Fable 5.2 gives a developer three things: advice, prompt text to go with it, and the order in which to apply the advice. The guide serves Claude Mythos 5.2 as well as Claude Fable 5.2. Claude Platform publishes it in the prompt engineering area of its docs, at `https://platform.claude.com/docs/en/build-with-claude/prompt-engineering/prompting-claude-fable-5-2.md`.